**Worked example: why a 40-turn Claude agent needs prompt caching**

Take an agent on the Claude API whose turns each add about the same amount of text, one unit. By default every request carries the full conversation so far, so turn 1 sends one unit, turn 2 sends two, and so on. A 20-turn task sends 210 units in total. A 40-turn task sends 820, and its first turn goes out 40 times. Doubling the turns nearly quadruples the input, which is what growth with roughly the square of turn count looks like. This is the reason to switch on prompt caching ahead of any other cost lever.

With caching, all 820 units are still sent, but the billing changes. The repeated prefix is charged at the cache-read rate, which differs by model and is a tenth of the input price or less, and it processes faster. Only the new material in each turn pays the cache-write rate of 1.25x the input price. The default cache lifetime is 5 minutes, and agent turns usually arrive seconds apart, so most tokens qualify for the discount.

Anthropic's measurements, each model at its default effort, show token cost per task without caching as a multiple of the cached cost:

| Workload | Model | Uncached cost |
| --- | --- | --- |
| Short Claude Managed Agents sessions | Claude Haiku 5.5 | 1.7x |
| SWE-bench Pro | Claude Sonnet 5.5 | 3.1x |
| SWE-bench Pro | Claude Opus 5.5 | 3.3x |
| Bug-report triage agent | Claude Sonnet 5.5 | 7.3x |

Shorter loops re-read less, so they save less. To judge your own agent, compute the share of input read from the cache. Across a full day of real traffic the median agent loop read 84%, and the top 10% read 94% or more. A share under about 80% is a reason to look for something breaking the cache.